A game developer named Tomasz is listing what his modding assistant must be able to do: browse a folder of level scripts, look at lines 40 to 60 of one long script, swap a value, add a line in the middle, and start a new script from nothing. He assumes each action needs its own hand-designed tool.

Claude's text editor tool, used through the Claude API, already defines all of these operations. It covers viewing the contents of a file or a directory, viewing a specific range of lines in a file, replacing text in a file, creating new files, and inserting text at specific lines. Each item on Tomasz's list matches one of the five. The schema for them is built into Claude, and Tomasz writes the functions that perform each operation when Claude requests it.